A hotel-booking service stores the current guest ID in a thread-local variable. Inside the code that handles Claude's asynchronous reply, the ID is usually missing and occasionally present, and the developer cannot see the pattern.

The explanation is which thread runs the code. Each Anthropic Java SDK client has a completion executor, which starts async requests and processes their responses. When a call completes, it also runs the callbacks chained onto the future with methods such as `thenApply`, so they normally run away from the thread that held the ID.

Three cases differ:

- A callback added after the future has completed runs on the thread that adds it, which accounts for the occasional success.
- Methods with an `Async` suffix, such as `thenApplyAsync`, do not use the completion executor.
- Handlers for async streams run on the `streamHandlerExecutor`.

Capturing the guest ID in a local variable before the call removes the dependence on threads.